**Check the platform before giving a self-hosted session memory**

Whether a session on a self-hosted environment can have persistent memory depends on where Claude Managed Agents runs. With Claude Platform on AWS or Claude Models on Google Cloud (Anthropic managed), it cannot: memory stores (beta) are unavailable to self-hosted sessions on both. Outside those two exceptions, the attachment written for a cloud session carries over, using the same `resources` array at creation. One restriction remains, which is that other resource types, such as files, are not accepted. A self-hosted environment takes only entries of type `memory_store`.